`close_on_presentation` is the name that anthropics/commerce-agents attaches to how a turn ends on models earlier than the Claude 5.5 models. On those earlier models, the reply's text comes ahead of the components and the chips end the turn. The 5.5 models, such as `claude-sonnet-5-5`, follow a different order in the repository's shopping and merchant agents: the components come first, and the reply's text arrives after them in a round of its own.